**One dated ID among the current Sonnet and Haiku models**

Of the non-deprecated Sonnet and Haiku models on Claude Models on Google Cloud (Google managed), only Claude Haiku 4.5 is addressed with a date, as `claude-haiku-4-5@20251001`. A developer switching from it to Claude Haiku 5.5 drops the suffix and passes `claude-haiku-5-5`. The four Sonnet releases on Agent Platform are also undated: version 4.6 is `claude-sonnet-4-6`, version 5 is `claude-sonnet-5`, version 5.5 is `claude-sonnet-5-5`, and version 5.6 is `claude-sonnet-5-6`.